**How hooks make worktree creation or removal fail**

Worktree creation in Claude Code fails when the hook errors or supplies no path. The path arrives on stdout from a command hook, or in `hookSpecificOutput.worktreePath` from an HTTP hook, and the event is `WorktreeCreate`. Removal fails when two things hold: the hook exited with a non-zero code, and the directory is still present afterward. JSON can't influence removal, because Claude Code throws away JSON output for `WorktreeRemove`.